Priya leads a four-person operations team at a logistics firm. She wants Claude to help her team link AI tools to outside services, and she is looking for one package that covers the job from first sign-in through to cutting off access.

The Claude marketplace lists a plugin for this work called MCP Connections - Automations.app, made by Automations.app. It offers 12 skills for MCP connections, meaning the links between an AI host and the servers that supply it with tools. According to its listing, the skills cover remote servers, OAuth, API keys, tool discovery, scoped agent access, safe gateway mapping, troubleshooting and revocation.

That list runs from authentication to revocation, which matches the span Priya needs. To get the plugin, she opens its marketplace page and selects "Add to Claude".